Elfcare is a plugin listed in the Claude marketplace, at claude.com/marketplace/plugins/elfcare, with the tagline "Explore your Elfcare test results." A person connects their Elfcare account and can then ask Claude questions about the health results that have been published to them. Two conditions apply to that connection: Claude's access is read-only, and it requires the user's consent.